**Q: Our contracts person asked which terms govern Claude Platform OAuth before we prototype. What do I send her?**

Tell her that Anthropic classifies Claude Platform OAuth as a Beta Service and provides it under two things: the agreement your company has with Anthropic, and the Service Specific Terms. The Commercial Terms of Service are one example of such an agreement, so she should check which agreement applies to your company.

- Commercial Terms of Service: https://www.anthropic.com/legal/commercial-terms
- Service Specific Terms: https://www.anthropic.com/legal/service-specific-terms

She should also know what the beta label implies. The software is prerelease, its endpoints, parameters, and behavior can change during the beta, and it might not be suitable for production use.